A new hire inherits an older server and is puzzled by its traffic logs. A tool call arrives, a connection stays open, an unrelated-looking request comes in later, and only then does the first call finish.

She is watching the elicitation workflow that Model Context Protocol (MCP) proposal SEP-2322 (created 2026-02-03, status Final) describes as preceding Multi Round-Trip Requests. Elicitation means the server asks the client for more information. The sequence ran as follows:

1. The client sent a tool call request.
2. The receiving server instance opened an SSE stream and sent the elicitation request on it.
3. The client sent the elicitation response as a separate request.
4. The original instance obtained that response and sent the tool call result on the same SSE stream.

Multi Round-Trip Requests replaces this approach as a breaking change; the current MCP specification governs the upgrade.